**Questions and answers: investigating payments with the Checkout.com plugin for Claude**

*What is the plugin for, and where is it found?*
The Checkout.com plugin is listed in the Claude marketplace on claude.com. Its stated purpose is to investigate, troubleshoot and understand payment operations. The listing's description uses the name Checkout.com MCP for the integration.

*How is it added?*
The listing page has a link labeled "Add to Claude".

*What does investigating payment operations involve?*
Under the heading "INVESTIGATE PAYMENT OPERATIONS", the listing says that users can query payment data and statuses and review their payment operations.

*Which tools carry the payments prefix?*
Four tools start with `payment-actions___`. The two whose names refer to payments are `payment-actions___get_payment_actions` and `payment-actions___get_payment_details`. The other two, `payment-actions___list_entities` and `payment-actions___list_processing_channels`, refer to entities and processing channels.

*Which account do the lookups draw on?*
They draw on the user's Production account. The listing names four things that can be looked up there: payment details, payment history, entities and processing channels.

*What level of access does the plugin have to that account?*
The listing describes it as read-only. A user can look up a payment's details or history through the Checkout.com MCP, and that condition applies to the Production account lookups for entities and processing channels as well.